**If we use Claude through our cloud provider, it's the identical API with a different invoice, right?**

Not quite. You can reach Claude through AWS, Google Cloud, or Microsoft Azure, and those cloud platform APIs do integrate with the provider's billing and its IAM (identity and access management). The catch is that feature availability differs by platform, and so does the timing of when a feature arrives. Check that the platform you are considering has the features you plan to use. Cloud platform access suits organizations with existing cloud commitments, specific compliance requirements, or a wish to consolidate cloud billing. When full feature access is the priority, the first-party Claude API is the better choice.